# Questions about Claude Approvals at large scale

**Our script writes the organization policy, the `.claude/approvals.yml` in our config repository. How large can it get?**
Claude Approvals refuses a policy file larger than 448 KiB. It also refuses one with more than 512 rules, 512 locals or 128 overrides, or with a list longer than 1,024 entries.

**What bounds apply within one rule?**
A rule can have 256 patterns, leaving out `"!"` items, and 16 overrides. Its `purpose` text stops at 1,000 characters. A condition can be 4,096 characters long and nest parentheses eight levels deep. Going over any of these gets the file refused.

**Can we delete the organization's policy file and start over?**
Deleting it stops the organization's rules from applying, and so does removing the Claude GitHub App from the config repository. Prepare before doing either. Take the `"@name"` and `org/<name>` references to shared locals and classifiers out of your repositories' policy files. In each repository that will have no rules, check how GitHub treats stale approvals and stop requiring the **Claude Approvals** check. When the file or App is gone, dismiss Claude's approving reviews on open pull requests in those repositories.

**Will a refactoring that touches thousands of files be evaluated?**
Approvals can evaluate it, but the result of a classifier (a check that a rule's condition reads, such as `claude/code_review`) can come back `incomplete`. Smaller pull requests get an answer from the classifier.

**Is there a point where evaluation stops?**
Yes. When a pull request changes too many files for Approvals to list and the policy is enforced, GitHub shows the check as **Action required** with the title **Change too large to evaluate**. Splitting the pull request resolves that as well.